**Q: What exactly is Claude Tag? I keep seeing the name but can't tell what it does.**

Claude Tag lets a team add Claude to a channel in a team workspace such as Slack. Once added, Claude follows along in that channel and keeps up with the whole team in real time, so it works with the group in the place where the group is already working. Team members can ask it for things right from the channel, including complex tasks that draw on chat history, shared documents and the tools it has been given access to. Claude Tag is available for Team and Enterprise accounts.